**Q: How do I work out which file holds a plugin's MCP server configuration?**

According to the cowork-plugin-customizer skill in Anthropic's anthropics/knowledge-work-plugins repository, you start with `plugin.json` and look for an `mcpServers` field:

```json
{
  "name": "my-plugin",
  "mcpServers": "./config/servers.json"
}
```

When the field is present, edit the file at the path it gives, which here is `./config/servers.json`. When `plugin.json` has no `mcpServers` field, the default is `.mcp.json` at the plugin root. One exception applies: if the field points only to `.mcpb` files (bundled servers), the skill says to create a new `.mcp.json` at the plugin root.